# How to Run Offline Transcription for Audits, QA Scoring or Archival Search with Zoom Scribe

These steps follow the `scribe` skill in the partner-built Zoom plugin for Claude. The skill recommends Zoom Scribe batch mode whenever transcripts must be generated offline for audits, QA scoring or archival search. Batch mode is also its choice for call archives and media libraries already in S3, where common uses are compliance and audit logging, QA scoring inputs, bulk transcript backfills, and searchable webinar or podcast archives.

**1. Build the request.** For media in S3, give the batch request an input prefix and an output prefix.

**2. Choose settings to match the review.** The skill prefers two settings, each under its own condition:

```
word_time_offsets=true
channel_separation=true
```

Use the first when reviewers need precise excerpts. Use the second for stereo call recordings.

**3. Submit the job** with `POST /aiservices/scribe/jobs`.

**4. Track its state.** A webhook or polling can do this. For large volumes of compliance or QA work, the skill prefers webhook plus queue ingestion instead of synchronous polling.

**5. Check each file.** Read `/jobs/{jobId}/files` to see which files succeeded and which failed.

**6. Ingest the outputs** into search, analytics or storage.

**7. Score downstream.** The skill's customer support voice-to-insights pipeline shows where analysis belongs. That pipeline ingests call recordings from storage or exported meeting assets, transcribes them with `scribe`, and stores each transcript with speaker and timing metadata. Sentiment, keyword, escalation and QA logic then run in the developer's own services after the transcript exists, and `scribe` stays focused on transcription.